**Why does my Claude response sometimes have `container` set and sometimes null?**

The field depends on the tools that were used. In a response from the beta Claude Messages API, `container` carries information about the container used in the request, and it is non-null if a container tool, such as code execution, was used. Its type is `BetaContainer` or null.

A populated `container` has three fields. `id` is the identifier of the container used in this request. `expires_at` is a string in date-time format giving the time at which the container will expire. `skills` is an array listing the Skills loaded in the container, and it can itself be null, so check for that before iterating over it.